Mei is a security reviewer asked to sign off on running managed-agent sessions inside Vercel Sandboxes. The agent can run arbitrary bash, so she wants to know what credential the process inside each sandbox uses to talk to Anthropic.

In the Vercel self-hosted sandbox quickstart (`anthropics/claude-quickstarts`), that process is `runner/runner.mjs`. It decodes the sessions token from the `ANTHROPIC_WORK_SECRET` environment variable, builds the Anthropic client with that token, and calls `handleItem()`, the per-item form of the TypeScript SDK's worker, which services one work item that something else already claimed. The token is scoped to a single session, so a leaked one cannot claim another session's work, and by default the environment key stays in the webhook function. Mei can confirm this under the project's Observability -> Sandboxes tab, where the `[runner]` output starts with `credential=per-session token`.